**Timeline: an enterprise agent from prototype to upkeep**

This sequence arranges recommendations from "Don't let infrastructure slow down your agent build," published by Anthropic on December 14, 2026 in its Notes from the Field series.

**While the use case is still in question.** The team builds a prototype on mock data and shows it as fast as it can. Anthropic generally recommends this in all instances. Its reasons are that Claude, for which the article specifies no model version, is very good at working backwards from prototypes, and that a realistic live demo convinces teams better than any architecture diagram.

**Week one.** Eight requests go out, most of them to other teams:

1. Production data access
2. Backend access and capacity
3. Test case schema and data intake
4. MCP gateway, one endpoint in front of the systems that the agent calls
5. Agent runtime, the place where the agent runs
6. Observability platform, which holds transcripts of runs
7. Evaluation harness, which runs and scores test cases
8. Security and compliance requirements

**Once the agent is in production.** The article says it is worth sampling production runs and converting new failures into test cases. Those samples enlarge the test set.

**When the business process changes.** The frozen copy of the data used for evals should be refreshed, together with the test cases. Evals need this maintenance in order to give a high-quality signal.

**At regular intervals.** Experts should verify that the graders, which score each eval result, are still scoring in the correct way.